**Could someone show me a curl command for removing a service account from a workspace? I assume my Admin API key goes in `ANTHROPIC_API_KEY`.**

Here is the call to the Claude API's Remove Workspace From Service Account endpoint:

```bash
curl https://api.anthropic.com/v1/organizations/service_accounts/$SERVICE_ACCOUNT_ID/workspaces/$WORKSPACE_ID \
    -X DELETE \
    -H 'anthropic-version: 2026-10-21' \
    -H "Authorization: Bearer $ANTHROPIC_API_KEY"
```

Your assumption about the key needs correcting. Despite the variable's name, the bearer value must be an OAuth access token with the `org:admin` scope, because this endpoint does not accept Admin API keys. Get the token from `ant auth login --scope org:admin` or from a workload identity federation rule. Set `SERVICE_ACCOUNT_ID` to the service account's ID and `WORKSPACE_ID` to the workspace's ID before you run the command.